Kenji, a product manager at a retailer, has watched his developers demo an impressive AI agent that never quite reaches real customers. He wants to learn what it takes to put one into production, and he would like to hear from a company already doing it.

One session at Code w/ Claude 2026 addressed both of his questions. Titled "How to get to production faster with Claude Managed Agents," it was billed as covering the fundamentals of building and deploying a production-grade agent. Anthropic's listing also promised a firsthand account of how Rakuten is using Managed Agents to power its work. Managed Agents is a Claude Platform offering that, by Anthropic's description, handles secure infrastructure, state management, permissioning, and the reworking of agent loops for every model upgrade, which developers previously had to spend development cycles on themselves.